Risk calibration, landscape and house style are gathered by the Litigation Legal plugin for Claude through an interview whose path depends on the user. An in-house, firm associate or solo role sets one branch, and a plaintiff, defense or both side sets another. This house cold-start appears in the plugin's listing as cold-start-interview.